An organization's zero data retention can apply to a Claude API Workspace while External Storage remains attached. The `BetaWorkspace` object from the beta Create Workspace endpoint reports that zero data retention applies through `inference_data_privacy.safeguards_storage`, the setting for data kept by Anthropic's safeguards systems, visible with `efs-2026-10-01` in the `anthropic-beta` header. The storage type used for this is `none`. No other storage field uses it, so it does not apply to `transcripts_storage`.